A contractor building a virtual showroom in Unity read about a useful video call in Zoom's native SDK documentation, but he cannot find it anywhere in his Unity project. The "Unity Common Issues" guide in the Zoom plugin's Video SDK skill, part of Anthropic's knowledge-work-plugins repository, addresses this case under the heading "Missing API from native docs."

Its first instruction is to confirm that the API exists in the Unity wrapper reference, not just in the native SDK docs. The wrapper is the layer through which Unity code reaches the SDK, and some features are unsupported there, so an entry in the native documentation does not settle the question. The second instruction is to implement fallback logic for features that the wrapper does not support. The contractor therefore looks the call up in the Unity wrapper reference and, if it is absent, writes an alternative path in his showroom code.